**Guidance that applies to only one stream of Cowork work**

Some directions make sense for one piece of work and nowhere else. A user preparing weekly team meetings might want Claude to know that the goal is to turn gathered data into a slide deck every week. Placing that in global instructions would apply it to all Claude Cowork sessions. To limit it to the relevant workspace, the user writes it in that project's own instructions, which function the same way but cover that project alone.